On paper, a change may look certain to speed up a Claude API task, and timing it may show the opposite: a prefetch that holds back the first token, or a smaller model that completes the work later. Only measurement exposes such results. The paper estimate rests on the task-time equation (calls × time to first token + output tokens ÷ output speed + everything else), a first-order approximation whose role is to decide the order in which changes are examined.